Moody's Credit MCP combines several kinds of credit input, as its Claude marketplace listing explains. It starts with comprehensive entity information, such as financials, ownership and management. To this it joins Moody's Ratings proprietary ratings and research, along with probability of default metrics. All of these are enhanced by unstructured data, for which the listing gives company filings, earnings transcripts, news and macroeconomic trends as examples.